**Code review: a Python summary of Claude Code Analytics API records**

The submitted function takes records already fetched from the Claude Code Analytics API, which reports daily Claude Code usage:

```python
def summarize(records):
    for r in records:
        who = r["actor"]["email_address"]
        edit = r["tool_actions"]["edit_tool"]
        rate = edit["rejected"] / edit["accepted"]
        label = "claude.ai plan usage" if r["customer_type"] == "subscription" else "Console usage"
        print(who, rate, label)
```

**Comment 1: actor handling.** Only `user_actor` records, from OAuth users, hold `email_address`. OAuth is the most common case, but users with an API key arrive as `api_actor` and hold `api_key_name`. Branch on the type.

**Comment 2: the formula.** A tool's acceptance rate is accepted divided by accepted plus rejected. With 45 accepted and 5 rejected edits, the answer should be 90 percent. Guard against a zero total too.

**Comment 3: the label is wrong.** `customer_type` can be `api` or `subscription`, yet both describe usage authenticated against the Claude Console organization. Sign-ins with a Claude subscription plan such as Pro, Max, Team, or Enterprise count toward the user's claude.ai organization and are never in these responses. Print the raw value.

Revised version:

```python
def summarize(records):
    for r in records:
        actor = r["actor"]
        if actor["type"] == "user_actor":
            who = actor["email_address"]
        else:
            who = actor["api_key_name"]
        edit = r["tool_actions"]["edit_tool"]
        total = edit["accepted"] + edit["rejected"]
        rate = edit["accepted"] / total if total else None
        print(who, rate, r["customer_type"])
```